**Finding a low-effort winner without buying every test**

Consider two teams trying to cut a Claude app's cost with an eval. The first picks its model using default effort and then adjusts effort, so a stronger model running cheaply at low effort stays invisible to it. The second tests all model and effort combinations, finds that option, and spends most of its runs on the costliest pairings. A third approach varies model tier and effort jointly and visits only some of the pairings; it is called the staircase walk.